**Q: New to the Anthropic Rust SDK here. A teammate needs to be put into one of our workspaces, and afterwards I'd like to check who's in it. Which calls do that?**

Both jobs belong to the workspace members resource, which you reach through the beta namespace with `client.beta().organization().workspaces().members()`.

Putting someone into a workspace is `add(MemberAddParams)`. The method is named `add`, not `create`. It sends `POST /v1/organizations/workspaces/{workspace_id}/members`, and awaiting it returns a `BetaWorkspaceMember`.

Checking who belongs to the workspace is `list(MemberListParams)`. It uses the same path with a different verb, `GET /v1/organizations/workspaces/{workspace_id}/members`, and returns a `Page<BetaWorkspaceMember>`, a page of those same member objects. So you would await `add` first and then await `list` to see the workspace's members.